**A builder chain for a Claude API message shrinks to one line in Java v3**

In v2 of the Java SDK, a user message for the Claude API was assembled step by step:

```java
MessageParam message = MessageParam.builder()
    .role(MessageParam.Role.USER)
    .content("Hello, Claude")
    .build();
```

That chain can't be kept in v3 (API version `2026-10-21`), because neither `builder()` nor `toBuilder()` remains on `MessageParam`. Pick the factory method that matches the role you used to pass. An assistant message calls for `ofAssistant` and a system message for `ofSystem`. The chain above, with its user role, turns into this:

```java
MessageParam message = MessageParam.ofUser("Hello, Claude");
```